**Someone told me the Mollie MCP server is all about taking payments and has nothing for balances, settlements or invoices. True?**

No, the tool list on Mollie's Claude marketplace page shows tools for each of those. Balances are covered by GetBalance and GetBalanceReport. Settlements have GetNextSettlement and GetOpenSettlement. For invoices there are GetInvoice and CreateSalesInvoice. Five of these six are named as retrieval tools, beginning with "Get", and CreateSalesInvoice is the one creation tool in the group. All six are part of the toolkit that the Mollie MCP server builds from the Mollie API for AI agents.